On Claude Platform, a URL found only in Claude's own output can't be retrieved by the web fetch tool, yet a client-side code runner can change that. If code written by Claude prints a URL, the tool result echoes it, and by default the URL becomes fetchable. Naming the runner in an `"except"` filter under `url_sources.client_tool_results` closes that path.

```json
{
  "tools": [
    {
      "type": "web_fetch_20260318",
      "name": "web_fetch",
      "url_sources": {
        "client_tool_results": {
          "type": "except",
          "tools": [{ "type": "tool_reference", "name": "run_code" }]
        }
      }
    },
    {
      "name": "run_code",
      "description": "Run Python code and return its output",
      "input_schema": {
        "type": "object",
        "properties": { "code": { "type": "string" } },
        "required": ["code"]
      }
    }
  ]
}
```